**Checking a machine for Zoom Video SDK development**

Windows 10 version 1903 is the oldest operating system that qualifies, and later Windows 10 versions and Windows 11 do too. The recommended architecture is x64, with x86 and ARM64 also accepted. On the tooling side, the machine needs Visual Studio 2019 or 2022 (Community, Professional or Enterprise) and Windows SDK 10.0.19041.0 or newer. Where the application is written in C#, .NET Framework 4.8 or later is required as well. These are the prerequisites for the Zoom Video SDK for Windows as stated in the Zoom plugin's `video-sdk/windows` skill.